A solutions architect is reviewing a Claude plugin for a client whose planning workspace has its own custom fields and several connected systems. He wants to know whether Claude has tools to look up that setup. The Dragonboat plugin lists five tools that begin with `get`:

```
get_custom_fields
get_org_integrations
get_portfolio_item_integrations
get_portfolio_item_pdlc_deliverables
get_system_field_names
```

Two of them concern fields: one for custom fields and one for system field names. Two concern integrations: one at the organization level and one for a portfolio item. The fifth, `get_portfolio_item_pdlc_deliverables`, is named for a portfolio item's deliverables in PDLC, the listing's term for work running from strategy to outcomes. His client would need a Dragonboat account with MCP enabled, accessed at `<your-account>.dragonboat.io/mcp`.